**Planning launch-day timing for a first EFS customer**

*Asked by a project lead:* I'm putting together the launch timeline for our first Enterprise Frontier Safeguards (EFS) customer on Claude Platform. We hold the bucket. Do I need to budget any waiting time before the cutover?

*Answer:* Yes. For your first customer, verify the setup before any real requests go out. Since you hold the bucket, the timeline has three parts:

1. Send harmless test requests with the customer's user profile ID through the workspace with EFS on.
2. Watch for new objects under `slab/` or `safeguards-data/slab/` in your bucket.
3. Wait 10 minutes, counted from the first new object, and then send real traffic.

If another workspace already sends data to that bucket, use the EFS setup guide's "Check your setup" section as your check.